Before sending a quarterly sales deck to two hundred regional staff, a marketing coordinator wonders how her charts look to colleagues who perceive color differently. Her own color vision is typical, so staring harder at the slides tells her nothing.

The step she needs is a test with a colorblind simulator, a tool that shows how an image appears to someone with color blindness. The data-visualization skill in Anthropic's knowledge-work-plugins repository on GitHub, part of the Data Analyst plugin, recommends that test and names two examples: Coblis and Sim Daltonism.

The concern is common enough to check for. In its color principles, the same skill states that 8% of men are red-green colorblind. She views each chart through Coblis or Sim Daltonism. Where two series become hard to separate, the skill's remedies are pattern fills, different line styles (solid, dashed, dotted), or direct labels.